# Review: a draft Allowed network hosts list for Claude for Government

**Allowed network hosts** is the Claude for Government setting that lists the hostnames tools may reach, for example to install packages or fetch web pages. It applies to Claude Desktop and Claude Code, and its default is **None listed**. An organization owner proposed these entries:

```text
intranet
*.gov
10.0.0.12
example.gov:8443
*
```

**`intranet`.** Claude Desktop ignores a name with no dot. Use the full domain name.

**`*.gov`.** A wildcard for a top-level domain is ignored too. Name each domain and its subdomains.

**`10.0.0.12` and `example.gov:8443`.** Entries are hostnames or wildcard patterns, not IP addresses or ports. Matching is by name, not by the address a name resolves to.

**`*`.** This is the entry that **Allow all** adds, and it allows every host. On macOS and Linux it has a second effect: while **Allowed workspace folders** is at its default, **Any folder**, Claude Desktop does not turn on the sandbox for shell commands in Code sessions.

The revised list:

```text
example.gov
*.example.gov
```

**Size.** The limit is 200 entries, and each hostname that **Add package registries** adds counts toward it.

**Scope.** The list covers web fetch and shell commands in Chat and Cowork, inline visualizations, the sandboxed shell commands of Code sessions on macOS and Linux, and those of the Claude Code command-line tool while **Shell command sandbox** is **On**. Hosts needed only by web search, connectors, or the app's own connections do not belong here, since those do not use the list.